To keep her code tidy, a product manager defines one drop-shadow setting at the top of her slide script and reuses it for six cards. She also plans to produce two files from the same script and wants one shadow to fall upward.

Anthropic's `pptx` skill (anthropics/skills repository) warns about all three plans. The `pptxgenjs` library mutates option objects in place, converting their values to EMU units on first use. A `shadow` or options object must therefore never be shared across two `add*` calls, and each call gets a freshly built object. Each output file also needs its own `new pptxgen()` instance, never a reused one. Finally, a shadow's `offset` must be ≥ 0, because a negative offset corrupts the file. An upward shadow uses `angle: 270` with a positive offset.